Not every fix for dropped reasoning on Claude Fable 5.1 is in the same state when the findings are handed over. One may be in place with its effect shown, another may exist only as a suggestion with an expected result, and a third may alter behavior with no evaluation available to judge it (safety fixes excepted). A Claude API preserved-thinking migration labels these "applied and measured", "proposed" and "needs an eval", one label per change.